**Q: Has Anthropic written anything about where a startup should begin with Claude Tag?**

Yes. Anthropic published "The Claude Tag guide for startups" on November 13, 2026, written by Michael Segner and Jacqueline Wibowo. Claude Tag is the product in which a team adds @Claude to its Slack channels. The authors say one of the most frequent questions from startup teams new to it is "which channels should I add Claude to first?" To help answer that question, they spoke with eight high-growth startups about how Claude Tag works inside their teams, and the guide shares the most common use cases, channels and insights from those conversations.